Writing a downloaded chart or report to disk under its unchecked filename exposes an application to path traversal, where directory parts in the name steer the write somewhere unintended. This applies to files that come from the Claude API's sandboxed code execution tool. Two precautions address it: keep such files in a dedicated output directory, and always sanitize the name first, using `path.basename()` in TypeScript or `os.path.basename()` in Python.

```typescript
import path from "path";

const safeName = path.basename(filename);
const target = path.join("outputs", safeName);
```